A trainer at an advisory firm has two questions about Claude for Financial Advisors: what can a newcomer be shown without touching client records, and what happens when a meeting's to-do list names a research piece?

Both answers involve `providers/`, the folder where Anthropic's plugin keeps notes particular to each connected system. The onboarding skill, `/onboarding`, reads the folder of each system the advisor has just connected, looking for an example to show a new advisor that needs no client data. One such file is `providers/cais/new-advisor-example.md`.

The post-meeting skill, `/post-meeting`, turns a meeting artifact or transcript into a CRM note and action items. When an action item names a research piece, the skill makes one search for it, and it reads the research provider's folder before that search.